A build engineer adapting a launch script is tempted to start the agent's process in the background and return immediately, hoping to free the host for the next job. In the OpenShell demo for Claude Managed Agents, part of `anthropics/claude-quickstarts`, returning early would end the work. A work item is the queue entry a session gets each time it has something to run. The poller, `ant beta:worker poll`, calls its `--on-work` script for each claimed session, and the `ant` CLI stops the work item as soon as that script returns. For that reason the demo's `on-work.sh` waits for the worker, `ant beta:worker run`, to exit. The result is that one poller serves one session at a time. Concurrent sessions come from running `./start.sh` in more terminals.